# Nested Documents in the Allotrope Simple Model

The Bio-Research plugin in Anthropic's `anthropics/knowledge-work-plugins` repository includes a skill called instrument-data-to-allotrope. Its field classification guide explains how to place raw instrument output into the Allotrope Simple Model (ASM). One topic that the guide marks as critical is nesting.

A common error, which the guide calls "flattening," is to put fields directly on a measurement document when they belong inside a nested structure. Flattening breaks schema compliance, and it discards the semantic context that the nesting supplies.

ASM groups fields by meaning. The `sample document` records what was measured: sample ID, locations and plate identifiers. The `device control aggregate document` records how the instrument operated, meaning its settings, parameters and techniques. The `custom information document` holds vendor-specific, non-standard fields that have no ASM mapping.

Instrument settings must go inside the `device control aggregate document`, which wraps an array named `device control document`. The guide assigns six fields to device control: `device type`, `device identifier`, `detector wavelength setting`, `compartment temperature`, `sample volume setting` and `flow rate`.

```json
{
  "measurement identifier": "TEST_001",
  "device control aggregate document": {
    "device control document": [{
      "device type": "liquid handler",
      "device identifier": "Pod1"
    }]
  },
  "aspiration volume": {"value": 26, "unit": "μL"}
}
```

When a vendor reports a field that matches no standard ASM term, it belongs in a `custom information document`. The guide's liquid handler example places that document inside an entry of `device control document`:

```json
"device control document": [{
  "device type": "liquid handler",
  "custom information document": {
    "probe": "2",
    "pod": "Pod1",
    "source labware name": "Inducer",
    "destination labware name": "GRP1"
  }
}]
```